Digital signs at a chain of car washes refresh their forecast banner on a timer. Each refresh has one job, which is fetching the weather, and a chatty reply with no lookup leaves the banner stale.

A forced tool call fits, provided the model accepts it. Claude Haiku 5.5 (`claude-haiku-5-5`) is one that does. In the Claude Messages API, `tool_choice` of type `tool` makes the model call the tool that you name:

```json
{
  "tool_choice": { "type": "tool", "name": "get_weather" }
}
```

There are two limits. With manual extended thinking (`thinking: {"type": "enabled"}`), no Claude model can be forced to call a tool, so use `auto` and explain in the prompt when to use it. Separately, Claude Opus 5.6 and 5.5, Sonnet 5.6 and 5.5, Fable 5.2 and 5.1, and Mythos 5.2 and 5.1 answer forced calls with a 400 error.